**Worked example: a drift report for a Claude Tag Bundle (Python SDK)**

A platform team stores the plugins it expects in a repository and wants a report whenever the live configuration differs. The configuration lives in a Claude Tag Bundle, which gives Claude tools and loads plugins in the Slack channels and workspaces it's attached to. Keeping a version-controlled plugin list is one of the intended uses of the Bundle plugins endpoints, part of the beta Claude Tag API for Claude Enterprise organizations.

The report only reads the Bundle, which takes the `read:claude_tag` scope on an Enterprise Admin API key in `ANTHROPIC_API_KEY`:

```python
client = anthropic.Anthropic()

expected = {"plugin_01Hq3vX8kZcN2mB7pR4tY9wL"}

result = client.beta.organization.claude_tag.bundles.plugins.retrieve(
    "capp_011CZkZjLP1cWxj5EtMmdgbq"
)
live = set(result.plugin_ids)

print("Unexpected:", live - expected)
print("Missing:", expected - live)
```

When nothing has drifted, the JSON response looks like this:

```json
{
  "type": "bundle_plugins",
  "bundle_id": "capp_011CZkZjLP1cWxj5EtMmdgbq",
  "plugin_ids": ["plugin_01Hq3vX8kZcN2mB7pR4tY9wL"]
}
```

An unexpected ID needs interpreting. It might be a plugin that someone added in claude.ai. It might also be an entry that doesn't load, such as a deleted plugin, because `plugin_ids` can hold those too.

The team chose to report drift instead of overwriting it automatically. An update replaces the Bundle's entire list, so sending `expected` would remove every plugin outside that set, including anything added in claude.ai. When a change is wanted, the team reads the list again, adds or leaves out an ID, and sends the full result. Changes to what a plugin contains are out of scope for this script; those go through the Plugins API.